A maintainer reviewing pull requests for Anthropic's financial services plugins worries about contributors who skip the automatic local step that raises a plugin's version number. He wants to know what catches the omission and where the rule is coded.

In the anthropics/financial-services repository, a `pre-commit` hook bumps a plugin's `version` so that a branch ends up exactly one patch ahead of `main`. A contributor can bypass the hook for a single commit:

```
git commit --no-verify
```

The backstop is the `version-bump` GitHub Action, which enforces the same one-patch-ahead rule on pull requests, so a skipped hook still meets the check there. The rule matters because a plugin's `version`, kept in `.claude-plugin/plugin.json`, gates update delivery to users who already installed it. The bump logic lives in `scripts/version_bump.py`.